`memory_store` is a resource type in Claude Managed Agents (beta), attached to a session alongside files and GitHub repositories. A resource with `type: "memory_store"` gives the agent persistent memory that carries across sessions. Each session can have at most 8 memory stores attached.